Finding a single channel by Slack's own channel ID doesn't require walking the whole channel list in the beta Claude Tag API for Claude Enterprise organizations. The list request can be narrowed to one channel, and in that mode pagination is off. A cursor or a valid limit sent along has no effect, and no cursor comes back. The query parameter that switches the list into this lookup is `slack_channel_id`.